**`thread` on a request handled by the fallback middleware**

`thread` ties a Claude API request to a message thread, and a message thread keeps one model. That conflicts with the client-side refusal fallback middleware (beta) in the Claude SDKs. When the middleware retries a refusal, it puts a different value in `model` and leaves `thread` as it was. For a request that continues a thread, the retry therefore fails with `thread_fingerprint_mismatch`. Omit `thread` from requests that go through this middleware.